**Q: We use Claude Code through Bedrock and I'm getting "Could not load credentials". Does Claude Code have its own special credential setup I'm missing?**

Claude Code uses the standard provider SDKs for Bedrock and Vertex, so you troubleshoot this error the way you would for any AWS or GCP CLI tool. For Bedrock, there are two things to confirm. First, this command should work:

```bash
aws sts get-caller-identity
```

Second, the `AWS_REGION` environment variable must be set, and it must name a region where your model is enabled. Check both before changing anything in Claude Code itself.